**Q: I've been writing API clients for years, and I'd like to branch on specific failures when a Claude workspace role update goes wrong. Where does the machine-readable code live?**

Read `error.details.error_code` in the response body. That is where the Claude API's Update Workspace Member endpoint, the beta organization endpoint that changes a User's workspace role, reports its specific error codes. There are two of them: `workspace_member_limit_exceeded`, which arrives with HTTP status 400, and `sandbox_egress_restricted`, which arrives with HTTP status 403. Branching on those two alone does not cover every failure, though. This endpoint can also return the general HTTP errors that any method in the Claude API can return, so your client needs a path for those as well.